A freelance bookkeeper on Claude Pro wants Claude to work with her invoicing service, but the vendor handed her a long secret string instead of a login screen. A custom connector handles this. Custom connectors link Claude to a remote MCP (Model Context Protocol) server, which provides tools and data over the internet. Most sign in through OAuth, but some use an API key or another fixed credential instead of OAuth or in addition to it.

On the connectors page she clicks "+ Add," then "Add custom connector," enters the server URL and clicks "Continue." Under Sign-in method she picks "API key," pastes the key and chooses how to send it under Send as. "Authorization: Bearer" adds the word "Bearer" for her. She finishes with "Add." The key is stored encrypted, like other connector credentials.